Aquarium hobbyists type their water test readings as loose sentences, and the app must store each one as a clean record. Its developer used to guarantee that by compelling the model to call a logging function. On Claude Sonnet 5.6 that request now returns a 400.

Forced `tool_choice` (`any` or a named `tool`) is unsupported on Claude Fable 5.2/5.1, Claude Mythos 5.2/5.1, Claude Opus 5.6/5.5 and Claude Sonnet 5.6/5.5. Two replacements exist. The first keeps the tool, switches to automatic choice and adds a prompt instruction such as "Call the logging tool for every reading":

```json
{"tool_choice": {"type": "auto"}}
```

Making the tool strict with `strict: true` gives schema-valid arguments. The second replacement is structured outputs, where the model's reply follows a schema. That suits this app well, since the function existed only to obtain a well-formed record.